**Q: We're building a dashboard that pulls finished batch output and stored files but must never run a prompt. Does any built-in role match that?**

`roles/claude.viewer` (Claude Viewer) does. On Claude Models on Google Cloud (Anthropic managed), this predefined IAM role holds every `get` and `list` permission on workspace resources, and those are the read-only permissions. Reading goes beyond metadata: `files.get` includes downloading a file's content, and `messageBatches.get` includes downloading a batch's results, which covers both of your dashboard's data sources. The role can't send messages, since that takes `messages.create`. It can't count tokens either, since that takes `messages.countTokens`, so a token-counting feature in the dashboard would fail with an HTTP 403 error under this role.